When a Claude request combines desktop control with the bash and text editor tools, just one of them calls for a beta header: the computer use tool, if it is the earlier `computer_20251124` or `computer_20250124` version. SDK users supply that header as an option and call the Messages API from the beta namespace rather than the standard client. In Java the method is `.addBeta()`, in Rust `.add_beta()`, in Go and C# the field is `Betas`, and otherwise the parameter is `betas`.